**Q: What's the biggest number of agents I can realistically put on one job in Claude Code? I assumed agent teams were the top end.**

Agent teams aren't the largest option. A team is a lead agent supervising peer sessions, and it amounts to a handful of long-running peers. Subagents, the workers Claude spawns, cover a few delegated tasks per turn, and skills, the instructions Claude follows, work at that same scale.

Dynamic workflows go much further, with dozens to hundreds of agents per run. A workflow is a JavaScript script Claude writes for your task and a runtime executes in the background, which suits something like a 500-file migration. Pro users switch workflows on from the Dynamic workflows row in `/config`.